**If I add safety language for Claude Opus 4.6, won't it start asking permission for every file edit?**

Anthropic's sample autonomy-and-safety prompt for Claude Opus 4.6 addresses both sides. It asks the model to weigh two things about each action: whether it can be reversed and how much impact it could have. Local, reversible work such as editing files or running tests is explicitly encouraged. The request to check with the user applies only to actions that are hard to reverse, affect shared systems, or could be destructive. The opening of the prompt reads:

```text
Consider the reversibility and potential impact of your actions. You are encouraged to
take local, reversible actions like editing files or running tests, but for actions that
are hard to reverse, affect shared systems, or could be destructive, ask the user before
proceeding.
```